**The power-on security key flaw found by a Claude Mythos-class model**

A Claude Mythos-class model, in Booz Allen's work, found a flaw in code that runs when a device first powers on, before the operating system loads. That code uses a security key stored on the machine to decide whether the device should lock itself or erase its data. According to Anthropic's October 6, 2026 article, the key was unprotected, so the operating system could swap in one that an attacker controlled. An attacker could then hold off the lock-or-erase step indefinitely.